**Q: What is the Claude Agent SDK, in a sentence or two?**

It is a collection of tools from Anthropic that helps developers build agents on top of Claude Code, Anthropic's agentic coding solution. In its September 29, 2025 article "Building agents with the Claude Agent SDK," Anthropic sums up the purpose this way: "At its core, the SDK gives you the primitives to build agents for whatever workflow you're trying to automate." In other words, the SDK supplies basic building blocks, and the developer assembles them into an agent suited to a particular job, whether or not that job involves programming.